**When an MCP event fires, does the server kick off my agent, or is that on my side?**

That happens on your side. In MCP Events, an official Model Context Protocol extension that is in Beta, the server's part is to deliver the event. The client SDK then hands each event to the agent runtime, and the runtime makes the decision about how to react. Starting a new agent turn is one example of a reaction.

Keep in mind that receiving an event never authorizes the agent to act. If the agent follows up with tool calls, those calls go through normal MCP authorization.